**Case study: three tasks, and what Claude's thinking did for each**

An online shop sends three kinds of request to Claude with thinking, the reasoning Claude performs before it replies.

The first task tags each support message with a one-word category. Short labels and lookups gain little from thinking, and Claude thinks little about them, so the team expects no improvement here.

The second task traces a rounding bug through pricing code. This answer depends on steps, which is where thinking helps most, along with math, analysis and agent work. The prompt carries no "think step by step" line, since thinking handles that already. Should the diagnoses prove shallow, the team will first raise effort (the tokens Claude spends on the whole response) and only afterward steer thinking through the prompt.

The third task asks for today's stock count, which the request never provides. Thinking cannot close that gap, because it adds no facts that Claude lacks.

For any of the tasks, the team can choose among the models that support thinking:

- Newest-numbered group: `claude-opus-5-6`, `claude-sonnet-5-6`, `claude-opus-5-5`, `claude-sonnet-5-5`, `claude-haiku-5-5`
- Fable and Mythos: `claude-fable-5-2`, `claude-mythos-5-2`, `claude-fable-5-1`, `claude-mythos-5-1`, `claude-fable-5`, `claude-mythos-5`, `claude-mythos-preview`
- Version 5: `claude-opus-5`, `claude-sonnet-5`
- Version 4 line: `claude-opus-4-8`, `claude-opus-4-7`, `claude-opus-4-6`, `claude-sonnet-4-6`, `claude-opus-4-5-20251101`, `claude-haiku-4-5-20251001`